When a side task runs within a single Claude Code session, in a separate context window, and hands back a summary, it was done by a subagent. When one terminal session launches teammate sessions for one task, that is an agent team. When Claude starts complete sessions that report to an ongoing project conversation, those are project threads, from the Projects public beta on Pro, Max, Ultra, Team, and Enterprise plans. The first and last can combine, since subagents remain available to a thread for side tasks.